Fatima tutors chemistry. In a chat she had Claude build a quiz with a feature that asks Claude to explain wrong answers, and she published it with the "Publish" button. Now she worries that thirty students will drain her usage, and one student wants to keep his own version.

A published chat artifact, meaning an artifact made in a Claude chat and given a public link, handles both cases. People signed in on Free, Pro, Max, or Ultra plans can copy and save it as well as view and use it, so the student signs in to Claude and saves it. For those signed-in people, features that use Claude count toward their own usage limits. Students without an account can still use the quiz, but they're asked to sign up for the features that use Claude.